**Which Go type signals that a tool with `AllowedCallers` is waiting for a result?**

Consider a `lookup_order` tool defined with `AllowedCallers: []string{"code_execution_20260120"}` for programmatic tool calling on the Claude API. When a call to it is pending, the response reports that call as a content block, and the application is expected to send back a result. In the Go SDK that block is a `ToolUseBlock`. Finding one means the follow-up request has two rules to meet: it must carry the container id, or the API rejects it, and its user message may contain nothing except `tool_result` blocks.